Homebrewers chat casually with a brewing assistant on Claude Sonnet 5.5 until someone asks why a batch stalled, which deserves deeper reasoning. Raising the top-level `effort` setting for that turn invalidates the cached conversation.

The Claude API can change effort from inside the conversation instead. Append a system message to `messages` with an empty content array and the new level in place of the dots:

```json
{"role": "system", "content": [], "output_config": {"effort": ...}}
```

The change lands after the cached prefix, so the prompt cache is preserved. This is a beta: send the `mid-conversation-output-config-2026-07-01` header. It works on Claude Opus 5, Opus 5.5, Opus 5.6, Sonnet 5.5, Sonnet 5.6, Fable 5.1, Fable 5.2, Mythos 5.1 and Mythos 5.2. Claude Haiku 5.5 supports it as well, but only with thinking on.